**Retiring one Docker host. Same Claude Enterprise MCP tunnel still runs on our cluster. Full removal, then reinstall?**

No. Full removal is permanent, and its archive step disconnects the tunnel's clusters and hosts, which would include the cluster you want to keep. Whenever some other cluster or host goes on serving the tunnel, follow the separate procedure for removing one cluster or host, and leave the tunnel itself in place.

A second situation also calls for a different route. Should you be retiring that host because you suspect the tunnel was compromised, skip the normal removal and follow the procedure for responding to a compromised MCP tunnel.